# How to set up and rotate a client certificate in Claude Code

Mutual TLS (mTLS) means that the client authenticates with its own certificate. These steps apply to enterprise environments that require Claude Code to present one.

**1. Name the files before launch.** The passphrase variable is optional and is for an encrypted private key.

```bash
export CLAUDE_CODE_CLIENT_CERT=/path/to/client-cert.pem
export CLAUDE_CODE_CLIENT_KEY=/path/to/client-key.pem
export CLAUDE_CODE_CLIENT_KEY_PASSPHRASE="your-passphrase"
```

**2. Start with debug logging** if you will want to confirm a rotation later:

```bash
claude --debug
```

Claude Code loads both files at startup. It reads them again whenever it applies settings, for example when your organization edits the `env` block in managed settings during a session.

**3. Rotate in place.** Write the new certificate and key to the same two paths. A running session adopts them without a restart: when an API request hits a connection-level error, such as a connection reset or a TLS handshake error, Claude Code re-reads both files and retries with the new pair. Versions before v2.1.232 didn't re-read on connection errors and held the loaded pair until the next settings application or restart.

**4. Check the log** for this line:

```text
Stale connection — reloaded rotated mTLS client material
```

Its absence alone doesn't show that the rotation failed, because Claude Code doesn't write it when the new pair arrives while settings are being applied.

**5. Restart if you export telemetry.** The OTLP telemetry exporters hold on to the certificate they loaded at first use, so a rotated certificate reaches your telemetry collector only after Claude Code restarts.